Orchestrator-run custom tools in Claude Managed Agents keep the same shape whatever they execute. The orchestrator, your process reading the session's SSE stream, receives an allowed `agent.custom_tool_use`, does the work, and replies with `user.custom_tool_result`. That work can be a request to a third-party API, a `gh` CLI command, a local eval script, or anything else that needs host-side authentication or binaries.